**Cleaning out old beta headers from our Claude API client. What happens to cache diagnostics if I delete `cache-diagnosis-2026-04-07`?**

Cache diagnostics keeps working without it. The feature left beta on the Claude API on September 23, 2026, and that header stopped being required. There is no rush to remove it either, because requests that still send it work as before. The opt-in is the `diagnostics` object on the Messages request, so make sure your cleanup leaves that object in the body. One change from that date affects all traffic: every `POST /v1/messages` response began to include a `diagnostics` field, which is `null` when the request didn't include a `diagnostics` object.